Kwame coaches a youth football team, and his name appears in match reports on several public sites. He imagines that Anthropic keeps a folder labeled with his name, collecting each mention, and he plans to ask for a copy of that folder.

That picture does not match how Anthropic handles the data used to train Claude. Anthropic does not look for information about particular individuals when gathering training material. If it incidentally collects personal data, such as a name or a work detail, it does not link that data to a specific individual. This is one reason there are limitations on what Anthropic can identify in response to a privacy rights request. If Kwame sees his personal data in a response from Claude, he can contact Anthropic and include details of that response.